Formality, energy and technical depth change with the context a brand is writing for; together they make up tone. Personality, values and the "We Are / We Are Not" pairs of attributes and counters hold steady across all content; these make up voice. The distinction is drawn under the heading Voice Constants vs. Tone Flexes by guideline-generation, a skill in the Brand Voice plugin that Tribe AI built for Claude Cowork.